**Seeing `credential_read_only` while renaming a Claude Tag credential from C#. Is there a request option that gets around it?**

The fix is outside the API. A `400` with `credential_read_only` means that your update or delete was aimed at a Bundle credential whose `read_only` field is `true`. The Claude Tag API can read such a credential, but a person has to change or delete it in claude.ai, and a rename counts as an update.

To avoid the error, retrieve the credential first and skip it when the flag is set. The field is `ReadOnly` in C# and Go, `readOnly` in Java and PHP, and `read_only` in the JSON response. The Claude Tag API is in beta and is offered only to Claude Enterprise organizations.